**`--load-stop-on-breach` (MCP Inspector CLI)**

`--load-stop-on-breach` ends a stepped MCP Inspector load run at the first stage that breaches a threshold, and sets `stoppedEarly.reason` to `threshold_breached`. It requires a threshold flag such as `--load-max-p99`. Without it all stages run, and the exit code is still `10` if any of them breached. Stepped runs are judged stage by stage, and the message names the first breaching stage. Any other early stop also ends the entire run.

```bash
mcp-inspector --cli <server> --method tools/call --tool-name search \
  --tool-arg query=mcp --load --load-steps 10,25,50,100 \
  --load-max-p99 250 --load-stop-on-breach
```